**A mod hook that throws, times out or returns the wrong shape**

When a hook in a Claude Code mod throws an error, exceeds its time limit, or hands back a wrongly shaped result, the session continues without it, so the mod can look like it does nothing. Repeated failures are easy to undercount, because each combination of event and failure kind is reported a single time until the next reload of the mod. For a line per occurrence, read the debug log, which `claude --debug` provides. The report names the mod and the event, then says `hook skipped:` with the reason, for example `first-mod: tool.call hook skipped: threw Error: boom`.